**503 Service Unavailable and customer-managed keys**

503 Service Unavailable is how the Compliance API local session messages endpoint (Claude Enterprise) responds when the organization's customer-managed encryption key cannot be used, for instance after revocation. The request fails instead of returning `content_unavailable` messages, the empty-content records used for other unreadable turns. A reason called `cmek_key_revoked` is reserved for content encrypted under an unavailable key. The endpoint does not currently send it, but clients should handle it to stay forward compatible.